"Why does the dashboard show a different ad spend from the file I exported?" Leila, who manages campaigns for an online cosmetics shop, asks this before a budget meeting. Her conversion and revenue figures also disagree with the exports, so she doubts the return-on-investment number in the Power BI report.

Her question falls to power-bi-metric-reconciliation, one of the skills in the Power BI Skills - Automations.app plugin on the Claude marketplace. The listing states that it is for reconciling Power BI cost, conversion, revenue, and ROI reports with source exports and a metric contract. ROI stands for return on investment. All four report types are the ones Leila is questioning, and the skill names two things to reconcile them with: the exports from the source systems and a metric contract. The "Add to Claude" link on the plugin's listing is how she gets the skill.